A user upgrades their client overnight and reopens yesterday's conversation. If the new version renders its own system prompt, the earlier `thinking` blocks stop matching on Claude API models with preserved thinking, for example Opus 5.5+, because each block's `signature` records the prompt it was produced under. The reopened conversation should instead send the exact bytes rendered when it began, and the same holds after a deploy, restart or template update. New text waits for a new conversation, a user-invoked reset, or a post-compaction request carrying no thinking blocks. This practice is called freezing the rendered prompt.